Managing a case queue in a Duvo workspace from Claude draws on tools named for single jobs. Three of them act in bulk: `bulkUpdateCaseStatus` is named for status changes, `bulkUpdateCasePriority` for priority changes and `bulkReprocessCases` for reprocessing. Creating cases is covered by `createCases` and labeling them by `assignCaseLabels`. All five appear in the tool list of Duvo, a plugin in the Claude marketplace.